**What comes back after archiving a thread**

A backend engineer at a publishing house is designing a database table to record each piece of agent work that her cleanup job puts away. She assumed that the call would return only a success flag and planned to assemble the details from her own logs.

She can fill the table from the response instead. The Claude API's beta Archive Session Thread endpoint for Managed Agents, `POST /v1/sessions/{session_id}/threads/{thread_id}/archive`, returns a `BetaManagedAgentsSessionThread` object whose `type` is `"session_thread"`. The object identifies the thread with `id`, `session_id`, `parent_thread_id` and `workflow_run_id`. It records times in `created_at`, `updated_at` and `archived_at`. The `agent` field describes the agent definition for the thread, `status` gives its execution status, `stats` holds timing figures and `usage` holds cumulative usage. Her schema should allow nulls for `archived_at`, `parent_thread_id`, `stats`, `usage` and `workflow_run_id`.